**Q: If a Claude mark turns up in an article, that proves Claude wrote it, doesn't it?**

It doesn't. A detected Claude mark, whether a watermark embedded in text or a Content Credential (C2PA metadata) on a file, indicates only that the content may have been generated or processed by Claude. It does not confirm the full provenance on its own.

Claude may not be the original author. People often use it to proofread, translate, summarize, or convert files, and the output can carry a mark even though the ideas, text, or data came from somewhere else. A writer's own article that Claude translated is one example. The content may also have changed afterward: marked material can be modified, excerpted, or combined with other material after Claude processed it.